**How workload shape changes the value of effort on the Claude API**

On Claude models that expose an effort parameter, `output_config.effort` scales how much thinking and tool-call depth a request receives without changing the model. Lowering it trades capability for cost, and the terms of that trade depend on the kind of work. The figures below come from Anthropic's published runs and are directional; the per-model curves change with each release.

*Research and knowledge work.* These curves were nearly flat. Running at `low` gave up a few points in exchange for a third to a half off the cost per task. The `medium` level matched the accuracy of `high` for noticeably less money, and `high` bought nothing measurable over `medium`. Lower effort is also faster.

*Long-horizon coding.* Here the tradeoff is real. Each step down in effort lost a few points of pass rate, single digits in the published runs, and delivered a substantially lower cost per task. At the top of the range, the highest settings bought little while costing a large multiple of the lower ones.

*Difficult tasks.* Difficulty alone does not justify high effort. On one deep-research benchmark, published scores were nearly level across `low`, `medium` and `high` while cost per task climbed with each level.

The practical consequence is that a team cannot pick a level from the task's reputation. An effort sweep, meaning the same sample of requests run at each level on the same model with outcomes and costs compared, is the only thing that shows whether additional effort still buys accuracy on a particular workload.